Graphs at an auction-house cataloging app went quiet, so a developer writes a diagnostic script: see where Claude's telemetry is sent, inspect one target, check which workspaces it covers, and fire a test. Nothing should be reconfigured.

Four IAM actions on Claude Platform on AWS, all in the `aws-external-anthropic` namespace, cover this for telemetry destinations:

```text
GET  /v1/organizations/telemetry_destinations
  ListAccountTelemetryDestinations
GET  /v1/organizations/telemetry_destinations/{id}
  GetAccountTelemetryDestination
GET  /v1/organizations/telemetry_destinations/{id}/workspaces
  ListAccountTelemetryDestinationWorkspaces
POST /v1/organizations/telemetry_destinations/{id}/test
  TestAccountTelemetryDestination
```

All four are account-scoped. Naming a workspace ARN on them has no effect, even for the action that lists a destination's workspaces, so the statement uses `Resource: "*"`. The test action starts with `Test`, which `Get*` and `List*` wildcards do not match, so the script's policy names it explicitly.